**The House Look of Anthropic's Small-Business Plugin**

Anthropic's small-business plugin, published in the GitHub repository anthropics/knowledge-work-plugins, gives Claude skills for helping to run a small business. Many of those skills produce an artifact, meaning an HTML page that the owner views. A single file, `small-business/shared/artifact-style.md`, governs how those pages look. It calls its visual system "the house look" and shares it across the plugin so that every page reads as the same product. Skills are told to read the file before building any HTML artifact and not to invent a new palette of their own.

The system starts from what the pages are for. They are back-office tools for a small business owner: a call sheet, a cash snapshot, a reorder list. The guide prefers polished and legible over flashy, rules out hero banners, marketing gradients and giant mission statements, and condenses the idea into one phrase: "A ledger, not a landing page."

Money is shown in the owner's terms. Each figure on a page carries the business's ISO currency code, as in `GBP 1,240` or `AUD 18,400`. The code comes from the `## Business context` block, the stored profile of the business, following `shared/currency-and-locale.md`. Where the guide's own examples use `USD`, they show the shape of an amount and set no default.

Restraint also applies to whether a page exists at all. A skill builds one when the owner will refer back to the output, print it, hand it to someone else or paste from it. A single number or a one-line answer stays in chat, because a page around one sentence is noise. When a page is built, it adds to the chat reply and never replaces it: the short answer still arrives in chat, and the page holds the full picture.